**Q: What is a "sign-in connection" in Claude's login feature, and who can cut it off?**

A sign-in connection is what Sign in with Claude (beta) creates when a sign-in includes offline access. Your app asks for offline access when it needs new ID tokens after the original sign-in, for example to check that the user's access hasn't ended. An ID token is the signed token that carries the user's approved details. Either side can end the connection: you as the developer, or the user. If you expect to need fresh ID tokens later, ask for offline access as part of the sign-in.